A developer who maintains a scheduling app writes a long, careful brief for a coding agent and expects to come back to finished work. Partway through, the agent reaches a decision she never thought about, and she wonders whether all the thinking was supposed to happen up front.

The claude.com article "A field guide to Claude Fable 5: Finding your unknowns," published July 6, 2026 under the Claude Code product, addressed this question. Its author described working with Claude Fable 5 as "an iterative process of discovering my unknowns before, during, and after implementation." Unknowns, in the article's usage, are the gaps between what a person gives Claude and the reality of the work. On that view, the developer's brief is one round of discovery, and she should expect further rounds while the code is written and after it is done.